**Multi-tenant isolation in the Claude Agent SDK**

Multi-tenant isolation in the Claude Agent SDK keeps each tenant's settings and memory separate using three options. `settingSources` / `setting_sources` selects which settings and CLAUDE.md files load, `env` sets environment variables for the Claude Code process, and `cwd` picks the working directory. In TypeScript, `env` replaces the subprocess environment, so spread `process.env` to keep inherited variables such as `PATH`. This example shows the three fields together:

```typescript
const options = {
  settingSources: ["project" as const],
  env: { ...process.env, ANTHROPIC_BASE_URL: "https://gateway.example.com" },
  cwd: "/path/to/repo",
};
```